When no settings level in Claude Tag names a model, Claude runs on the product's default model. Once one or more levels do name one, the nearest of them determines the choice, which may be given as a specific model identifier or as a model line's name. The setting that carries this is called `model`, a String in the workspace `settings` that `anthropic_beta_claude_tag_slack_workspaces` returns in the Anthropic Terraform provider.